**I've edited the bad value for our Claude Enterprise MCP tunnel. What has to be true for me to deploy next and skip the credentials work?**

One of two situations. The simple one is that the domain was the only wrong value. The other requires three conditions together:

1. The install's connect token appears on the correct tunnel's page.
2. The fingerprint of the install's certificate authority (CA) appears there too, and it isn't revoked.
3. Setup never passed using a setup token from another tunnel.

If the ID was wrong and any of the three fails, get credentials for the correct tunnel first: store a connect token unless yours is already on that page, and let the tunnel trust your CA.